**When a slow MCP tool call goes to the background**

An MCP tool call that is still running after 2 minutes (120000 milliseconds) becomes a background task in Claude Code by default. That threshold is adjustable on v2.1.212 and later through `CLAUDE_CODE_MCP_AUTO_BACKGROUND_MS`. To stop calls from being backgrounded automatically, use `0`. Zero has a second effect in interactive terminal sessions, where Claude then waits for MCP tasks as well.

```json
{
  "env": {
    "CLAUDE_CODE_MCP_AUTO_BACKGROUND_MS": "0"
  }
}
```